**Q: Minimum viable tool use on the Claude API: one request, right?**

It takes two requests. The smallest tool-using program has one tool, one user message, one tool call and one result, and in the Anthropic Python SDK it calls `client.messages.create` twice.

The first request sends the user message together with the tool definition. Claude replies with a `tool_use` content block, which is its request to call the tool, and `stop_reason` is `"tool_use"`. Your code runs the tool. The second request sends the output back in a `tool_result` block so that Claude can write its answer to the user.

This single-tool, single-turn design assumes the tool is called exactly once. Tasks needing several calls use a loop that continues until `stop_reason` is no longer `"tool_use"`.